Marta, a front-end developer, wants a script to run whenever Claude edits or creates a file. She listed the two tool names in square brackets, `["Edit", "Write"]`, and the script has not run once.

What she set up is a Claude Code hook, and its `matcher` field, which selects the tools that the hook responds to, must be a single string. A JSON array there means the hook never fires. Several tools go into one string joined with `|`:

```json
"matcher": "Edit|Write"
```

Claude Code lists an array matcher as an invalid setting when an interactive session starts and in `claude doctor`. If the array sits under `PreToolUse`, `PermissionRequest`, or `PreSkillShellCommand`, none of that file's other hooks load either. After saving the change, Marta can run `/hooks` to confirm that the hook appears.